**I lost my environment's ID. How do I find it again?**

*A teammate created our Claude Managed Agents environment and didn't save the ID anywhere. I'm using Python.*

List what exists, then fetch the one you need. An environment is the reusable sandbox configuration for your sessions, and because Managed Agents is in beta, the Python SDK methods live under `client.beta.environments`:

```python
environments = client.beta.environments.list()

env = client.beta.environments.retrieve(environment.id)
```

`list()` returns your environments, while `retrieve()` takes an ID and returns that single environment. Unless someone archived or deleted it, your teammate's environment is still available. Giving each environment a unique, descriptive `name` at creation, such as `python-dev`, makes it easier to tell them apart later.